Go code that deletes Admin API keys lost its endpoint in version 2.26.0 of the Anthropic Go SDK (2026-12-21), one week after version 2.22.0 (2026-12-14) had introduced deletion. The other key features from 2.22.0 were reading and updating Admin API keys, listing them, narrowing the API key list by type and by principal, and a new field called `key_type`.